Every file in a Zoom Meeting SDK for Windows project should open with the same two includes, in this order, before any other header:

```cpp
#include <windows.h>
#include <cstdint>
```

The Zoom plugin in Anthropic's knowledge-work-plugins repository gives this rule in its build checklist. It is the thing to confirm when Visual Studio reports compiler errors such as `C2061: syntax error: identifier 'uint32_t'`.